A light red fill marks a difference cell whose value is not 0, and a light green fill marks one that equals 0. Status cells follow a separate three-color scheme, with red for a fail indicator, yellow for a warning and green for a pass indicator. Together these rules are the conditional formatting for the Checks tab, as specified in `references/formatting.md` of the 3-statement-model skill in the model-builder plugin of Anthropic's GitHub repository anthropics/financial-services.